**Claude Code gave me a wrong fix. I've reworded my request three times and it still isn't right. What am I missing?**

Show Claude the failure itself. When Claude Code produces an incorrect result, pasting the error message or the failing test back into the conversation is far more effective than rephrasing what you originally asked for. So if the change broke a test, copy that failing test into your next message, and if you got an error, paste its text. Anthropic's Claude Code champion kit gives this as the advice to offer colleagues who report a bad result, with the Common workflows documentation as the follow-up resource.